Before one early release of Claude Code, Anthropic's terminal coding tool, the startup of MCP servers blocked the app itself from starting up. That release removed the blocking, and it also made the startup timeout for MCP servers adjustable. The version was 0.2.41, and the setting that controlled the timeout was the `MCP_TIMEOUT` environment variable.